Years ago, Helen's wealth management firm added its own record types and extra data fields to its client system, because the standard ones didn't match how the firm works. As the system's administrator, she wants to know whether Claude could reach those additions or only the defaults.

The firm runs on Wealthbox, a CRM (customer relationship management system) for financial advisors and wealth management firms. The Wealthbox connector for Claude works with the custom objects and custom fields specific to a firm, which is what Helen's additions are.

It handles other upkeep that falls to her as well. Through the connector, users add comments and tags to keep records organized, and they link related contacts together. When Helen needs to find a colleague or group, the connector looks up users, teams and workspaces across the organization.